**`cowork_global_instructions` and its claude.ai counterpart**

`cowork_global_instructions` holds what a member entered under **Global instructions** in Cowork. Its sibling, `conversation_preferences`, holds what the member entered under **Instructions for Claude** in claude.ai. The Claude Compliance API returns both from `GET /v1/compliance/organizations/{org_uuid}/user_preferences`, which is in beta and open only to Claude Enterprise organizations. Each setting is attached to the person's account, so the text does not vary with which of the member's Enterprise organizations appears in the path.